**Routing rules for a travel assistant built on the Claude API**

The assistant receives two kinds of conversation: quick booking lookups and long itinerary planning. These rules say which decisions are made once and which can change from turn to turn.

**Rule 1. A conversation gets its model when it opens, and keeps it.** Lookups and planning are different kinds of traffic, so they can run on different Claude models. The router acts at the start of a conversation and never again within it.

**Rule 2. The router does not upgrade a conversation in progress.** A model switch partway through has two costs. The prompt cache, which spares Claude from reprocessing a conversation's unchanged prefix, starts over. For many pairs of models, the thinking that the earlier model produced is dropped too.

**Rule 3. Hard turns get more effort on the same model.** Effort sets how many tokens the model spends. A planning chat mixes routine turns ("move dinner to eight") with demanding ones ("rebuild the week around a cancelled flight"). The per-message form of effort raises the level only for the user turns that need it and keeps the cached prefix, which a model switch would lose.

**Rule 4. Something has to label the hard turns.** When the traveler presses a "replan trip" control, the application already knows the task type and can use it. For free-text messages with no known type, a classifier makes the call. The classifier's own wait counts toward latency, and its mistakes count as well.

Per-message effort has restrictions, and rules for when a change takes effect, so check its current documentation before implementing Rule 3.